# Error Lookup Card for Claude Opus 5.6

A 400 status from Claude Opus 5.6 has several possible causes, so the code alone doesn't identify the problem. Match the error against what the request contained.

| What the request contained | What Claude Opus 5.6 returns | What to do |
|---|---|---|
| Any content, from an organization that lacks 30-day data retention and isn't eligible for zero data retention | 400 on the Claude API; 403 on Claude Models on Google Cloud (Google managed) | Meet the retention requirement. On Google Cloud the 403 continues until data sharing is turned on. |
| A returned thinking block whose preceding system prompt, tools, or messages changed | "bound to a different conversation" 400 on the Messages API, by default | Check whether your code edits earlier turns. |
| The `computer_20251124` tool | 400 | Move to `computer_toolset_20260801` and update the agent loop. |
| An MCP connector server name such as `localhost:8080` | 400, because of the colon | Rename the server. |
| `speed: "fast"` when fast mode isn't available for the request | An error | Check fast mode availability and update these requests. |
| A batch request with `max_tokens` above the standard limit | An error | Keep output within the standard limit. |

Several rows surprise teams because Claude Opus 5.5 behaves differently. It accepts `computer_20251124` on Amazon Bedrock, it accepts some server names that Claude Opus 5.6 rejects, and it might accept a request with edited earlier turns. On Claude Opus 5.5 the `output-300k-2026-03-24` beta header raises the batch output limit, while on Claude Opus 5.6 the header has no effect.

Short MCP server names made of ASCII letters, digits, hyphens, and underscores need no change; test any other name. The `max_tokens` parameter is spelled `maxTokens` in Java and PHP, and `MaxTokens` in C# and Go.